**I figured only an admin could switch on Claude Approvals. Is that right, and how do we keep it off?**

Turning it on doesn't take an admin. Once the prerequisites are met, anyone who can merge a policy file into the repository's default branch can turn Claude Approvals on. The policy file, `.claude/approvals.yml`, holds the rules for who has to approve GitHub pull requests.

The organization-wide off switch belongs to an Owner or a Claude Ship admin of the Claude organization. After one of them turns Approvals off for the whole organization, it stays off even when someone merges a policy file. Approvals is part of Claude Ship and is in public beta on Team and Enterprise plans.